**Agent code with locked-down networking can't redeem a credit token**

*Same retry logic, new runtime: it now executes in a sandbox with limited networking. Claude API returns 400. Fix?*

Remove the token and send the retry again. The message you're likely seeing is this `invalid_request_error`:

```text
fallback_credit_token: cannot be redeemed from a sandbox with restricted network access; retry without it
```

Fallback credit (beta, header `fallback-credit-2026-07-01`) normally lets a token from a refusal reduce the caching cost of a retry on another model. This error is about where the request came from: code running in a sandbox with limited networking sent it. The remedy that the API names for this case is a retry that carries no `fallback_credit_token`.